**Why an older scheduled task may not run in a new Claude Code session**

A scheduled task saved by a Claude Code version before 2.1.329 may fail to run in a new signed-in session, because that release (November 19, 2026) made most such tasks need scheduling again. Resuming the task's own session with `--resume` still runs it. For the opposite need, keeping a session's scheduled tasks from running again on resume, 2.1.329 changed an exit choice to end them, unless the exit happens while Claude is responding. That choice is 'Exit and stop tasks'.